The network policies of the `cma-sandboxes` Helm chart, such as `cma-sandbox-internet` and `cma-sandbox-baseline`, do not govern traffic from a Claude Managed Agents sandbox pod to the cluster's own nodes. Kubernetes always allows a pod to exchange traffic with the node it runs on, and most policy engines do not apply address-range rules to cluster nodes. An operator therefore has to close the ports that a node listens on at the nodes themselves.